# How to archive a Managed Agents session thread on Amazon Bedrock

The Claude API's Managed Agents endpoints on Amazon Bedrock are in beta. One of them, Archive Session Thread, archives a single thread, meaning one execution thread inside a session.

**1. Collect two identifiers.** Both are strings, and both go in the URL path. `session_id` uniquely identifies the session that owns the thread. `thread_id` uniquely identifies the thread that you want archived.

**2. Build the route.** The method is POST, and the path ends in `/archive`:

```
POST /anthropic/v1/sessions/{session_id}/threads/{thread_id}/archive
```

**3. Sign and send the request.** This curl command signs the call with AWS SigV4 (Signature Version 4) credentials held in environment variables:

```bash
curl https://bedrock.$AWS_REGION.amazonaws.com/anthropic/v1/sessions/$SESSION_ID/threads/$THREAD_ID/archive \
    -X POST \
    -H 'anthropic-version: 2026-10-21' \
    -H 'anthropic-beta: managed-agents-2026-04-01' \
    --aws-sigv4 "aws:amz:$AWS_REGION:bedrock" \
    --user "$AWS_ACCESS_KEY_ID:$AWS_SECRET_ACCESS_KEY" \
    -H "x-amz-security-token: $AWS_SESSION_TOKEN"
```

The region appears twice, once in the hostname and once in the `--aws-sigv4` string. The access key ID and secret access key travel through `--user`, and the session token goes in the `x-amz-security-token` header.

**4. Read the timestamps in the reply.** A 200 response carries the thread object, which has three date-time fields. `created_at` records when the thread was created, and `updated_at` records when it was last updated. `archived_at` records when the thread was archived, and it is null for a thread that is not archived, so code that parses it has to accept null as well as a date-time string.